A product manager is sketching two designs for a defensive security service built on Claude. In the first, customers use the finished tool and never instruct the model themselves. In the second, customers get a box where they type their own instructions and read whatever the model returns. She needs to know which design fits the category that Anthropic's Cyber Verification Program (CVP) calls a constrained product.

The first one does. Under the CVP, a constrained product is one where customers use something the organization built for defensive security work but can't direct the model or see its raw output. The second design fails on both counts, since customers would be steering the model and reading its raw responses. To apply as a constrained product, her service has to keep both the control of the model and its raw output away from customers.